**Resolving `helpers/` relative includes in the Zoom Video SDK for Linux**

Relative includes that begin with `helpers/` need `${CMAKE_SOURCE_DIR}/include/zoom_video_sdk` on the include path of a Zoom Video SDK for Linux project, listed together with `${CMAKE_SOURCE_DIR}/include`:

```cmake
include_directories(
    ${CMAKE_SOURCE_DIR}/include
    ${CMAKE_SOURCE_DIR}/include/zoom_video_sdk  # For helpers/ relative includes
)
```

In the "Common Build Errors" guide of the partner-built Zoom plugin for Claude, listing both directories is the stated fix for the error "helpers/zoom_video_sdk_*.h: No such file".